An analyst is building a weekly chart of how often each network permission gets exercised, and he wants his totals to match the tool's own. For one rule he sees two log lines per request but a count of only one.

The openshell-policy reference in anthropics/claude-quickstarts counts usage per rule from allowed OCSF records of two classes: Network Activity (4001) and HTTP Activity (4002). It groups them by the `firewall_rule.name` field. Denied decisions are never counted as use.

The two-line case comes from how NVIDIA OpenShell logs a rule with no `protocol: rest`. The connection is logged under the rule's name, and that line counts. The request is logged on a second line with no rule name, and that line is dropped. His chart will agree only if it also ignores the unnamed line.